An investment banking vice president has drafted twelve pages of instructions for Claude on building pitch materials. A colleague suggests cutting them, and he asks what harm extra length could do.

The skill-creator skill in Anthropic's financial-services repository answers this with a principle it calls "Concise is Key." A skill is a package of instructions and resources that extends Claude's capabilities, and the guide states: "The context window is a public good." The reason is that a skill does not have that window to itself. It shares the space with everything else Claude needs: the system prompt, the conversation history, the metadata of other skills, and the actual user request. Every page the vice president adds takes room from those other items, so the guide's advice points him toward trimming his draft to what the pitch task requires.